Prompts and responses never appear in Safety Cases, in Safety Notices, or in your Safety Case Responses. Your own team can read this group of data, and Anthropic can as well, which sets it apart from Transcripts, the readable prompt and response copies that Anthropic's identities can't read in your bucket. The beta feature Enterprise Frontier Safeguards (EFS) refers to the three items together as Safety Correspondence.